**One of my Claude plugins is hooked up to an outside service. Do I have to uninstall the whole plugin to cut that link?**

You don't. The link is a bundled connector, meaning an MCP connector packaged inside the plugin that gives Claude access to an external tool or data source. Open the plugin from your plugins list at claude.ai/customize/plugins/yours, find the connector under **Connectors** on the plugin's page, and disconnect it. The plugin remains installed.

Its skills still load, since they do so whether or not anything is connected. However, a skill that relies on that connector's service can't reach the service until the connector shows **Connected** again.